A plain request typed into any Claude chat is enough to get an animation, for example "Animate how our pricing plans compare, for the sales kickoff" or "Make a short walkthrough of the setup steps for new customers." Users can also pick the format explicitly through the message box, where "Output" offers a "Motion" choice. Both routes create an animation with Claude Motion, a beta feature of the Team and Enterprise plans.